When a delegate (a non-admin allowed to run smart reports in Claude Enterprise) clicks "New report", every group, department, or cost center assigned to them is preselected, nothing else is offered, and the choice can be trimmed down. That menu is called "People in scope". The rest of their view is restricted too: Analytics shows them just Smart Reports, and reports they ran themselves are what fill the list titled "Your reports".